An in-house lawyer reviewing the team's reply tools asks which requests from people to see, delete or correct their data are too sensitive for standard wording.

These are data subject requests, and the legal-response skill in Anthropic's Legal Productivity Plugin (`/legal-response dsr`) names seven cases in which Claude should escalate and not use a template:

- The request involves a minor's data, or is from or on behalf of a minor.
- It comes from a regulatory authority, not an individual.
- The data is subject to a litigation hold.
- The requester is a current or former employee with an active dispute or HR matter.
- The scope is unusually broad or appears to be a fishing expedition.
- The data is processed in a jurisdiction with unique requirements.
- Special category data (health, biometric, genetic) is involved.

The skill's universal triggers, which cover all inquiry categories, apply as well.